**Q: We run a few hundred service accounts in our Anthropic organization. Can I pass `limit=500` to the list endpoint and pull them in a single call?**

No, 500 is over the cap. On `GET /v1/organizations/service_accounts`, the List Service Accounts endpoint in the Claude API's beta organization API, the optional `limit` query parameter sets the number of results per page and ranges from a minimum of 1 to a maximum of 100. Leave it out and each page holds 20 results, the default.

For several hundred accounts, request `limit=100` and then follow the `next_page` cursor from each response, sending it back as the `page` query parameter, until `next_page` comes back null. Authenticate with an `org:admin`-scoped OAuth access token, since Admin API keys are refused.